Each quarter, the finance manager at a publishing house asks the Claude Owner to forward invoices and seat counts. The Owner is tired of being the messenger but doesn't want to hand over full control of the organization.

On a Claude Enterprise plan, a custom role can carry admin permissions, which open specific administrative areas, such as billing or privacy, to members without making them Owners. In the role editor under Organization settings > Roles, the Permissions tab sets each admin area to No access, Can view, or Can manage.

For the finance manager, the Owner sets Billing to Can view, which gives read-only access to invoices and seat counts. Can manage would add changing seats and updating payment methods. No access hides an area from organization settings. The role is assigned to the manager's group, and it applies only if her member role is "Custom."